**Moving self-hosted Claude Managed Agents from Docker Compose to Kubernetes. Is the `cma-server` path for workflow `sched` commands the same?**

No. To list dynamic workflow runs (beta) on Kubernetes, the binary is `/usr/local/bin/cma-server`:

```bash
kubectl -n cma-server exec deployment/cma-server -- /usr/local/bin/cma-server sched -config /etc/cma-server/config.yaml runs
```

Use the earlier object names here if your server values file sets `earlierNames: true`.

On Docker Compose the path depends on the CPU: `/opt/cma-server/bin/linux_amd64/cma-server` for `x86_64` and `/opt/cma-server/bin/linux_arm64/cma-server` for `aarch64`. Run this from the directory that holds `docker-compose.yml`:

```bash
docker compose exec cma-server sh -ec '
  case "$(uname -m)" in x86_64) plat=linux_amd64 ;; aarch64) plat=linux_arm64 ;; esac
  exec "/opt/cma-server/bin/$plat/cma-server" sched -config /etc/cma-server/config.yaml runs'
```